Back from a month of leave, a data engineer finds that Claude Code quits immediately at launch. His sign-in has expired, his company requires fresh policy before startup, and he assumes he is locked out, since signing in seems to need the tool that won't open.

Claude Code leaves a way back in. His organization uses `forceRemoteSettingsRefresh`, which makes the CLI exit when it can't freshly fetch server-managed settings, the policy delivered from Anthropic's servers on Teams and Enterprise plans. The `claude auth` subcommands are exempt from that check, so he can run:

```
claude auth login
```

The same exemption covers the startup exit for clients signed in through a Claude apps gateway. It exists so users can re-authenticate when expired credentials are the reason the settings fetch fails. If `api.anthropic.com` is unreachable, the forced-refresh check still makes the CLI exit.